**Does the Safety Cases API tell me who sent a flagged message?**

One of our items has `"actor": null`, and our reviewers want a name.

**Answer:** It tells you which sender Anthropic recorded, when there is one. In a message read from the Safety Cases API (beta, part of the Compliance API), `actor` holds that sender, and a message never has more than one. A `null` means Anthropic has no sender on record for that message.

For the human who actually wrote the prompt, turn to your own logs of message IDs. Look up the flagged message's ID, such as `msg_01XFDUDYJgAACzvnptvVoYEL`, in those logs to find the person behind it.